**Actions in Anthropic's Email Agent Demo**

The Email Agent Demo is a demonstration email client from Anthropic, powered by Claude and the Claude Code SDK and published in the claude-agent-sdk-demos GitHub repository. Anthropic intends it for local development only. It should not be deployed to production or used at scale, since it keeps email credentials in plain text environment variables and has no authentication or multi-user support.

One of the demo's skills is action-creator, defined in `email-agent/agent/.claude/skills/action-creator/SKILL.md`. Its job is to write action templates: TypeScript files, tailored to one user, that carry out an email operation with a single click in the chat interface.

Each action lives in `agent/custom_scripts/actions/` and has two exports. The `config` object holds the template's metadata and its parameter schema. The `handler` function runs the operation with whatever parameters it is given, and it does the work by calling methods on `ActionContext`, the object that provides capabilities such as the email API, sending mail and calling AI.

A template is distinct from an action instance. The template is the reusable file. An instance is what the agent creates during a conversation when it supplies specific parameters to that template, and it shows up in the chat as a clickable button.

That click is also what separates actions from listeners, the demo's other kind of operation. An action is user-triggered, so it runs when someone clicks it in chat. A listener is event-triggered and runs automatically.